**Search or obligations: choosing the right part of Ironclad Contracts**

The Claude marketplace lists Ironclad Contracts (claude.com/marketplace/plugins/ironclad) as a plugin with two jobs: getting contract answers faster through plain-language search, and managing contractual obligations. The kind of task determines which part applies.

**If the task is to find contracts or get an answer about them,** it is a search task. Of the plugin's six tools, the one named for search is `conversational_search`. Ironclad illustrates this kind of request with two questions. One filters by agreement type and time, "which MSAs are expiring in the next 90 days", where MSA stands for master service agreement. The other filters by clause: "show me vendor agreements with termination for convenience clauses".

**If the task is to record or change an obligation,** it belongs to Obligation Management. Here Claude can create, read, list and update contractual obligations that are tied to Ironclad records. The details of an obligation are its type, name, description, status and owner. The other five tools in the plugin carry obligation names: `create_obligation`, `get_obligation`, `list_obligations`, `list_obligation_types` and `update_obligation`.

**Before starting obligation work,** two questions need answers:

1. Is Ironclad's Obligations add-on in place? The Obligation Management tools require it.
2. Do the user's permissions cover the record in question? Access through the plugin follows the same repository-record permissions as the Ironclad product itself.